# Briefing: what the ip-legal portfolio skill leaves to attorneys and the business

**Subject.** The `/ip-legal:portfolio` skill in the ip-legal plugin of Anthropic's claude-for-legal repository tracks IP deadlines in a register. Several of its outputs are items for a person to decide or carry out.

**Renewal.** The skill treats renewal as a business call and does not make it. The questions are whether the mark is still in use, whether the patent is still valuable and whether the domain still matters. The skill shows the deadline and the cost, and the business and the attorney decide.

**Expiring patents.** Running `/ip-legal:portfolio --audit` lists patents that expire in the next 24 months, including those with no maintenance deadline. The business may want that list for product planning, continuation strategy or a licensing window.

**Brand watch.** The same audit compares registered marks with the watch list in CLAUDE.md → Brand protection. A mark missing from the list is flagged as a gap, and the attorney decides whether to add it.

**Ownership.** If an entity register is available, the audit flags any asset whose `owner` is not a currently active entity there, since recordal of an assignment may be needed. One entity entered under differing name strings is surfaced for cleanup.

**Filings.** Nothing is filed by the skill. It sends the attorney "file §8 now" triggers, referring to the §8 trademark declaration, with the deadline and what to bring. Execution belongs to the attorney or foreign associate.

**Incoming records.** New assets arrive from assignment recordals, from prosecution skills when an application is filed or a mark clears, and from clearance skills when a mark is adopted and a filing is queued.